Checking whether a spreadsheet's formulas are accurate, and finding its errors and common mistakes, is a task that Claude's Pitch Agent plugin assigns to a dedicated component. The audit can be limited to a selected range or one sheet, or it can cover the entire model, and financial-model integrity checks such as balance sheet balance are included. In the plugin's marketplace listing, this component appears as `audit-xls`.